**Q: I approved my deploy script on the Recently blocked tab in Claude Code, and it got blocked again on the retry. I thought approving it there allowlisted the command?**

It doesn't. Approving an action on the **Recently blocked** tab of `/permissions` adds no permission rule. It lets Claude retry, and in auto mode, where a classifier reviews Claude Code's tool calls, the retried action goes through the check again. A second block is therefore possible.

To let the command through from now on, add an `allow` rule. In the CLI, you can add one from the **Auto mode** tab of the same `/permissions` dialog, which appears when auto mode is available to your session and saves your changes to `~/.claude/settings.json`.